**Welcome note for a developer's first week with Claude Managed Agents**

You will build on two surfaces here: the Messages API, and Claude Managed Agents (beta), where Anthropic hosts stateful agents and their tool execution. The `claude-api` skill that comes with Claude Code helps with both.

For ordinary work, describe the task or name a subcommand:

```text
Build a streaming chat UI with the Claude API in TypeScript
```

```text
/claude-api migrate this code base to the latest Claude Opus model and re-tune effort
```

Either way, the skill loads the documentation for the relevant language and guides Claude with current API patterns and best practices.

When you need a new Managed Agent, start the onboarding interview:

```text
/claude-api managed-agents-onboard
```

It explains Agent configs versus Sessions, templates an agent config, configures environments and tools, and sets up the session loop. It also emits runnable code in your language.

Learn one rule before you read that code. The flow is Agent (once) → Session (every run), and it is mandatory. You create each agent a single time and refer to it by ID afterwards. The `model`, `system` and `tools` settings belong to the agent and never to the session.

Managed Agents also requires the beta header `managed-agents-2026-04-01`. You may not see it in SDK code, because the SDK sets it automatically on every `client.beta.agents.*`, `client.beta.environments.*`, `client.beta.sessions.*` and `client.beta.vaults.*` call.